`/effort` is the Claude Code command for the effort level. Version 2.1.72 simplified the levels to low, medium, and high, removing max. It introduced the symbols ○ ◐ ● and a brief notification in place of a persistent icon. Resetting to the default is done with:

```
/effort auto
```

Claude Code 2.1.73 then improved `/effort` to work while Claude is responding, matching the behavior of `/model`.